**Q: Best way to make `schema_compilation_rate_limit_exceeded` go away on Claude Opus 5.6? I assume reusing one schema fixes it everywhere.**

Reusing schemas helps, but not everywhere. The error (a 429 on the Claude API, a 529 on Amazon Bedrock and Vertex AI) means your organization used up its share of time for compiling JSON output schemas on Claude Opus 5.6 or Claude Sonnet 5.6. There are two general fixes: retry later, or cut down the number of different schemas you send.

A single schema can still trigger it. The error is more likely even with one schema in these setups:

- on Amazon Bedrock
- on Vertex AI
- with HIPAA readiness
- with a customer-managed encryption key

If any of those applies to you, lower the pace at which you send requests.